**Changing global instructions in Cowork**

To alter global instructions for Cowork in Claude Desktop, a person uses Settings. Having Claude edit a file during a session stopped working as a route to that result on 2026-11-10: version 5.1231.0 ended the link through which Claude's edits to the session's CLAUDE.md carried over into the global instructions.